**Can tool result clearing replace compaction and pruning altogether?**

*It looks like the cleanest option for my computer use agent: fewer tokens, and nothing breaks. What's the catch?*

It solves only the token half of the problem. In a conversation that uses Claude's computer use tool, tool result clearing saves tokens and leaves thinking valid, which pruning (removing older screenshots) doesn't do on models with preserved thinking.

The catch is that a cleared screenshot is still counted toward the Claude API's limits on image count and request size. A long loop that relies on clearing alone keeps approaching those limits. You still need to shorten the history before it gets there: with on-demand compaction (beta) on models with preserved thinking, or by pruning older screenshots on other models.